**Exact method name, please: details for one file in the Claude Files API, Python SDK.**

The method is `retrieve_metadata`, on `client.files`. Pass it the file ID, and it returns an object that describes that single file:

```python
file_info = client.files.retrieve_metadata("file_011CNha8iCJcU1wXNR6q4V8w")
print(f"Filename: {file_info.filename}")
print(f"MIME type: {file_info.mime_type}")
```

The `filename` attribute holds the file's name, and `mime_type` holds its MIME type, the label for its format, such as `application/pdf` or `image/png`. Here `client` is an `anthropic.Anthropic()` instance. Since the Files API is no longer in beta, the call goes out with no beta header, provided that you run SDK 0.124.0 or later. The Files API can't be used on Amazon Bedrock or Google Vertex AI.